**Q: New to this. My Claude Platform workspace uses our own encryption key, and a request just came back with a 503 and `cmek_key_unreachable`. What should I do?**

Retry the request. The 503 `cmek_key_unreachable` error means Anthropic couldn't reach the workspace's customer-managed encryption key (CMEK), the key you keep in your own key management service. The full message is:

```text
The workspace's customer-managed encryption key could not be reached. Try again shortly. If this continues, check that the key is available in your key management service, or contact Anthropic support.
```

Should the retries keep failing, confirm in your key management service that the key is available. Anthropic support is the other route for a 503 that continues.